A new hire at a solar installer inherits a ticket that reads only "complete the post-approval steps with Anthropic." He maintains the company's quote-drafting assistant on Claude Platform and has no idea where those steps begin.

Setup for Enterprise Frontier Safeguards (EFS), which is in beta, runs in the Verification Portal, Anthropic's site for applying to programs, at portal.anthropic.com:

1. Under **Programs**, open **Enterprise Frontier Safeguards**.
2. Click whichever setup button appears, such as **Finish setup**.
3. Answer the prompts, which ask how each organization is used and whether it processes protected health information (PHI).
4. Stop at the terms, then accept them or finish without them, according to what the company decided.

Some choices, including linking an organization and selecting **Customer use**, can't be undone by the company itself, so he should gather the answers first.